When someone tells Claude "we got a subpoena" or "served with a subpoena", or hands over a subpoena, a civil investigative demand (CID) or a third-party document request for evaluation, one skill in claude-for-legal's litigation-legal plugin is written to fit the situation. Anthropic named it subpoena-triage. The command is `/subpoena-triage`, and the arguments it hints at are a file path and a slug:

```
[path-to-subpoena] [--slug=custom-slug]
```